Drafting a legal form, template or other document falls outside Westlaw Deep Research, as does a command to execute a task, and for both Claude is told to suggest CoCounsel. Questions about particular judges, attorneys or parties, and analytics questions like how often a justice ruled in favor of a side, are instead pointed to Litigation Analytics on Westlaw. These referrals are set by `cocounsel-legal:deep-research`, the research skill of the CoCounsel Legal plugin.